On a Friday evening, a sports-club newsletter tool tries to unlink a club by its `uprof_` ID and receives `503`. Nobody looks at the job until Monday. Is repeating the call enough?

Not entirely. With the Claude Platform OAuth revocation endpoint (beta; behavior can change), timing depends on the parameter. A request sent with `connection_id` can be retried at any time after a `503`. A request sent with `user_profile_id` should be retried within a day. Past that window, the retry still ends active connections, but it doesn't revoke what's left of the connections that Friday's failed request ended, such as their OAuth tokens.

On Monday the developer should also send each stored `connection_id`, one per request. That depends on having saved the `ocon_` IDs, which only the `authorization_code` grant returns.